**I just installed the Claude Code extension for VS Code on a new laptop and the panel looks nothing like it does on my desktop. Can I get the old one back?**

You can. What you're seeing is the panel's "new look". Claude Code 2.1.339 (December 7, 2026) changed the VS Code extension so that new installs start in it, which fits a fresh laptop differing from a machine where the extension was installed earlier. To return to the previous appearance, open the settings and turn off this option:

```
claudeCode.newLook
```

The change in that release was specifically about which look a new install begins with.